**Migration note: moving a Claude API client from Cloud Run to GKE**

An inference worker on Cloud Run reaches the Claude API through Workload Identity Federation (WIF), which trades a Google-signed identity token for a short-lived Claude API access token. The team plans to move it to Google Kubernetes Engine (GKE). Both platforms can obtain such a token, as can Cloud Functions, App Engine and Compute Engine, because each has access to the instance metadata server. On GKE this depends on Workload Identity.

*Before the move.* Google issues identity tokens automatically once a service account is attached, so the Cloud Run side took one flag:

```bash
gcloud run deploy my-service \
  --service-account inference-worker@my-project.iam.gserviceaccount.com
```

*What changes.* The cluster needs GKE Workload Identity enabled, and the Kubernetes service account is bound to the Google one by annotation:

```yaml
apiVersion: v1
kind: ServiceAccount
metadata:
  name: inference-worker
  namespace: prod
  annotations:
    iam.gke.io/gcp-service-account: inference-worker@my-project.iam.gserviceaccount.com
```

*What stays.* With the binding in place, the GKE metadata server answers at the same fetch URL and returns a token with the same `https://accounts.google.com` issuer and the same `email` claim. The decoded payload follows the Cloud Run and Compute Engine shape: `iss`, `aud` (`https://api.anthropic.com`), `sub`, `azp`, `email`, `email_verified` and `exp`. The Anthropic-side issuer and federation rule are therefore configured the same way as they were for Cloud Run.